`/brand-review` and `/performance-report` are two skills included in Claude's Marketing plugin, where a skill is a set of steps written down for Claude. `/brand-review` reviews content against your brand voice, style guide and messaging pillars. `/performance-report` builds a marketing performance report containing key metrics, trend analysis, wins and misses, and prioritized recommendations. Both become usable in any chat after the plugin has been added.